An Opsera account is a prerequisite for one of the security plugins in the Claude plugin marketplace, and a free trial of that account is available. The plugin in question reaches Opsera's cloud platform through MCP (Model Context Protocol) to deliver its analysis of a codebase. Its name in the marketplace is Opsera DevSecOps.